**When your key or bucket blocks a flagged message read**

Your own customer-managed key or bucket can refuse a request to read a flagged message through the Safety Cases API, and the result is a 400 error. A refusal by the bucket is reported as `storage_bucket_unreadable`, while one by the key is reported as `cmek_key_disabled`. When Anthropic is unable to determine which of the two refused, the value is `customer_storage_refusal_unattributed`, and both need inspecting. These values appear in `error.details.error_code`. Retry once the cause is corrected; a 400 that persists is a matter for your Anthropic account team.